Claude Models on Google Cloud comes in two versions, Anthropic managed and Google managed. Both identify Claude Sonnet 5.6 by the same model ID, `claude-sonnet-5-6`, so the choice between them has no effect on the string that selects the model. It is also identical to the ID used when calling Claude Sonnet 5.6 directly on the Claude API.